**For appointment-style video in Flutter, the backend issues a token for each appointment, correct?**

Correct, according to the Video SDK Flutter guide in the Zoom plugin, which is part of Anthropic's knowledge-work-plugins repository. Its "Telehealth or support session app" scenario states: "Session token issued by backend per appointment." The token therefore comes from the backend, and each appointment gets its own.

That scenario has a second point, about the app's role. The app controls audio and video, and it does so with strict permission and consent flows. Both points apply to the scenario as a whole, which covers telehealth sessions and support sessions under one heading.